A professor who has just installed an AI tool for her housing clinic has a short gap before class and wants to know how long setup takes and what she will be asked. In Anthropic's legal-clinic plugin (GitHub repository anthropics/claude-for-legal), setup is this command:

```
/legal-clinic:cold-start-interview
```

The skill opens by describing itself as a one-time setup for the clinic, lasting ten to fifteen minutes. It asks about practice areas, jurisdiction and how she supervises, then asks her to point to the clinic handbook and any filing guides or local court rules she gives students. What the interview learns feeds `/ramp`, the onboarding that students run at the start of each semester, and every other command in the plugin. Only the clinic's supervising attorney can run it.